# Timeline of a Sentry triage deployment on Claude Managed Agents

The quickstart in `managed-agents/sentry` of the anthropics/claude-quickstarts repository passes through the stages below.

**Installation and provisioning.** Work begins with `uv sync`, followed by `./agents/setup.sh --org <slug> --project <slug>`. Partway through the script, the user approves access in a browser, leaving only **Inspect Issues & Events** and **Seer** checked on Sentry's screen.

**Deployment and first run.** Two commands follow:

```
uv run python deploy.py
uv run python run_now.py
```

By this stage an organization's policy may have shown itself. A credential validation of `invalid` during setup, or a first run that fails with `mcp_authentication_failed_error` or with 403s inside tool results, means that the Sentry organization is rejecting the user-bound MCP OAuth token. The cause is SSO (single sign-on) enforcement or a similar policy, and it is not peculiar to any one organization.

**Scheduled runs.** Each time the cron schedule fires, a Managed Agents session starts, runs Sentry MCP search and, optionally, Seer root-cause analysis. The agent's definition combines `mcp_servers` with a fail-closed `mcp_toolset` that enables four tools: `search_issues`, `search_events`, `get_sentry_resource` and `analyze_issue_with_seer`. The report is written to `/mnt/session/outputs/TRIAGE_REPORT.md`.

**Later extension.** Adding a resource takes one more file, such as `memory_stores/<name>.yaml` or another `vaults/<name>.yaml`, added to the `ant apply` line in `setup.sh`, which as shipped reads `ant apply --yes agents environments vaults`. The resource's ID is then recorded in `claude-lock.json`, where `lockfile_id()` reads it in the same way that `deploy.py` reads IDs.